**Can the `error_description` on an `unauthorized_client` response narrow down what's misconfigured?**

Yes, for the code exchange in Claude Platform OAuth linked billing (beta). The text `the client is not registered for this grant` means the app has no operator service account, so choose one in the Claude Console. A description that names a workspace problem points to one of two things: the default workspace is missing or archived, or the operator service account isn't a member of it.

A separate case is the Console reporting that the service account no longer exists. For any cause beyond these, contact Anthropic support, or your Anthropic account team if you have one.